**We're adding exhibitors to a Zoom Events event by API, and a colleague says sponsor tiers are grouped with the exhibitor endpoints. Is that so?**

Your colleague is right. In the Events reference of the partner-built Zoom plugin, from Anthropic's knowledge-work-plugins repository, the Exhibitors tag includes `ListSponsorTiers`, although its path ends in `sponsor_tiers`. The tag's six operations are these:

```
GET    /zoom_events/events/{eventId}/exhibitors                getExhibitors
POST   /zoom_events/events/{eventId}/exhibitors                createExhibitor
GET    /zoom_events/events/{eventId}/exhibitors/{exhibitorId}  getExhibitorInfo
PATCH  /zoom_events/events/{eventId}/exhibitors/{exhibitorId}  updateExhibitor
DELETE /zoom_events/events/{eventId}/exhibitors/{exhibitorId}  deleteExhibitor
GET    /zoom_events/events/{eventId}/sponsor_tiers             ListSponsorTiers
```

To add an exhibitor, send POST to the `exhibitors` path. Reading, updating or deleting one requires its `{exhibitorId}`.